**Q: I use `.with_raw_response` in the Anthropic Python SDK, in both sync and async code. What has to change going from 0.x to v1?**

In v1, `.with_raw_response` returns new response classes, and the body is read through method calls. In async code, `.parse()`, `.text` and `.content` become `await response.parse()`, `await response.text()` and `await response.read()`. In sync code, `.text` becomes `response.text()` and `.content` becomes `response.read()`.

```python
# Async client, v1
response = await client.messages.with_raw_response.create(...)
message = await response.parse()

# Sync client, v1
response = client.messages.with_raw_response.create(...)
body = response.text()
```

Watch the rename in particular: the replacement for `.content` is called `read()` in both styles.